Hana maintains a client library for the Model Context Protocol (MCP). A contributor opened a pull request for finding servers over HTTP and justified every design choice by quoting one proposal document, treating it as the rulebook. Hana wants to know whether that document can settle the review.

The document is SEP-2127, "MCP Server Cards - HTTP Server Discovery", an Extensions Track proposal created on 2026-01-21. It reached Final status and is preserved as a historical record of the design as accepted. Changes made to the protocol after finalization do not appear in it.

Hana can use SEP-2127 to understand why Server Cards, metadata documents that describe MCP servers before a connection, were designed as they were. For authoritative requirements, she should check the pull request against the current MCP specification and its changelog.